**Hoping to build an alert for when someone is added to or removed from a group. We're a linked Console org with EFS, and the parent hasn't turned on the Compliance API. Feasible from the Activity Feed?**

Not yet. Group changes, like your members' sign-ins, are activities that belong to the parent organization, the Claude Enterprise organization that centralizes identity, SSO, and SCIM for its linked organizations. Accepting the Enterprise Frontier Safeguards (EFS) terms starts recording for your linked Claude Console organization alone. While the parent's Compliance API stays off, parent-level activities aren't recorded, so `GET /v1/compliance/activities` has no group change or sign-in events for your alert to act on. The endpoint still returns your own organization's activity to a credential restricted to your organization.